A product person, designer or maker wondering which work to give an AI can start by asking whether the task is implementation or judgment. Handing over implementation tends to be safe, whereas handing over judgment tends not to be. This distinction is a key takeaway about delegation from the opening lesson of "AI Fluency for builders", a Claude Academy course that teaches learners to decide if, when and where to delegate to AI.